A warehouse-inventory SaaS team wants an agent that fixes a stock-count bug, gets it reviewed and adds tests. They need to settle who edits the code and who sorts out overlapping review comments.

The specialist pattern in Claude Managed Agents (beta) divides this within one multiagent session, where a coordinating lead delegates to agents in separate threads. The lead, for example on `claude-opus-5-6`, makes the change itself. It sends one review brief to several read-only reviewers and gives a test writer a self-contained brief, such as the module path, the behavior to pin down and the test command.

When reports return, the lead removes duplicate findings and checks each remaining one against the code. The fix and the summary stay with the lead. Reviewers can be limited to `read`, `glob` and `grep`, and the test writer's `system` prompt can forbid editing non-test code.